**The smallest set of high-signal tokens**

A developer deciding what an AI agent should keep in its context window is looking for the fewest tokens that carry strong signal and make the desired result as likely as possible. The reasoning is that the window has a finite size and additional tokens bring diminishing marginal returns. Anthropic's engineering blog sets out this view in its post on effective context engineering for AI agents, where the search for that minimal, high-signal set is described as the central discipline of context engineering.